Someone who uses up a Claude plan allowance with usage credits (pay-as-you-go usage on paid plans) switched off has to wait, and Claude says how long. For the five-hour session limit, the error reads "5-hour limit reached - resets [time]". For the weekly limit, the text is "You've reached your weekly limit. It resets [day] at [time]." Users on a paid plan with usage credits enabled get a different message in place of these errors.